**The server values file and `has invalid keys`**

The server values file carries the settings of self-hosted Claude Managed Agents on Kubernetes, under the `server.config` key. That is the place to edit when the log says `has invalid keys`. In a message like `'server' has invalid keys: {setting}`, the name shown for `{setting}` is something the release you're starting doesn't have. Find that entry, delete it, and run the command that failed once more.